**I already have one rollup rule written out for TRES Finance. Which skill tells me exactly what it would match?**

Use tres-rollup-review. The TRES Finance plugin for Claude Code splits rollup work between two skills. The tres-rollup-rules skill discovers and proposes rules (a rollup rule consolidates repetitive sub-transactions into one entry per interval), and it also lists and deletes them. It passes two kinds of job to the separate tres-rollup-review skill: computing the exact impact of a single rule that has already been specified, and reviewing rules that are submitted or pending. Its routing instructions say that requests like "review this specific rule" or "what would this rule match" are handed off to tres-rollup-review.